`ZoomCCContext` is the object that the Zoom plugin's Contact Center iOS patterns (in Anthropic's knowledge-work-plugins repository) create during context setup. Three properties are set on it: `cacheFolder`, which points to the app's documents directory; `userName`; and `domainType`, which is `.US01` in the example. The finished object is then assigned to the `context` property of the shared `ZoomCCInterface` instance.

```swift
let context = ZoomCCContext()
context.cacheFolder = NSSearchPathForDirectoriesInDomains(.documentDirectory, .userDomainMask, true).first!
context.userName = userName
context.domainType = .US01
ZoomCCInterface.sharedInstance().context = context
```